**The `name` field of a Claude API client tool**

`name` identifies a client tool, which is a tool that the developer defines in the request's `tools` parameter and runs in their own code. On the Claude API, its value must match this regular expression:

```
^[a-zA-Z0-9_-]{1,128}$
```

The pattern allows lowercase and uppercase letters from a to z, the digits 0 to 9, underscores and hyphens. The length runs from 1 character to 128. Names such as `get_weather`, `get_stock_price` and `database_query` all match it.